**No filter in the code, yet blocks are missing**

A search for code that drops reasoning by block type finds nothing, but saved assistant turns from Opus 5.5+ or another preserved thinking model have lost it anyway. One cause is a save routine that omits blocks whose text has zero length. The Claude API leaves that text empty by default and puts the reasoning in another field, `signature`. The omission therefore counts as filtering, the same as an explicit rule against `thinking` or `redacted_thinking` blocks.